A microscopist added his projects from the standalone Claude Science app to Claude and found gaps: a 400 MB dataset, a 60 MB image and a 90 MB table were all missing.

Size limits apply to the move. Files over 250 MB don't come over, which accounts for the dataset. The limit drops to 30 MB for most images, for some other files, and on the Free plan, which likely explains the image. Skipped files stay where they were on his computer, and he can attach some of them to a chat separately.

The table may be a different case. If a file was within these limits yet was skipped for its size, he should add his work again at claude.ai/move-claude-science.